On November 12, 2026, Team and Enterprise customers of Claude were told that a new meeting feature was rolling out to their plans in beta. That feature, which adds Claude to Google Meet calls to take notes, is called Claude Meetings. Anthropic's changelog marked it as Beta and listed Team and Enterprise as its account types.